**Designing the memory layout for a coding assistant with many users and several repos. How would you split it up?**

Give each purpose its own memory store. In Claude Managed Agents (beta), a memory store carries information from one session to the next, and the recommended layout is several small, purpose-built stores: one for each user, one for shared domain knowledge, and one for project-specific context.

The reason is capacity. The 10,000-memory limit applies to each store separately, and a store at that limit rejects new memories, although existing ones stay readable and editable. A single general-purpose store concentrates all growth against one limit, while scoped stores make it less likely that any of them fills up.